**Should we tell customers to approve our app from a shared login, so staff turnover doesn't break billing?**

That isn't necessary. With Linked billing, part of Claude Platform OAuth (beta), the connection between your app and a customer is held by the customer's whole Claude organization. The person who approves needs the Admin or Billing role, but the link isn't tied to them afterward. If that employee leaves, your app stays linked.

Management carries over as well. Any member with the Admin or Billing role can open the Linked platforms page (https://platform.claude.com/keys/linked-platforms) in the customer's Claude Console and manage the connection there.

One testing case differs: removing the test user who approved a connection from your app's **Test users** list ends that connection.